**Why a blocked session keeps coming back to your runners**

In a Claude Code self-hosted environment (public beta, Team and Enterprise plans), a cloud session whose opening message was blocked by a proxy does not go away when the runner stops it. The undelivered message stays pending, so a runner that can serve that owner takes the session once more and stalls just as before. This repeats for as long as the proxy remains unchanged. To end the cycle, go to claude.ai/code and archive the session.